**Q: I've got a few skills turned on in Claude and I basically live in Excel and Outlook all day. Is there any way to use them there, or are they stuck in the Claude app?**

They carry over. Skills you've enabled in your Claude settings are also available in the Microsoft 365 add-ins: Claude for Excel, PowerPoint, Word, and Outlook.

There are two ways to trigger one. You can describe your task naturally, and Claude recognizes when a skill applies and uses it, with no separate invocation needed. If you'd prefer to choose the skill yourself, type `/` in the add-in's sidebar to see the available skills and select one, for example `/debug` or `/deck-check`.